**Q: I have repo admin rights, cloud permissions, and Claude model access sorted out. What's left to build before Claude Code GitHub Actions runs through our cloud?**

With the prerequisites met, you create four things, in this order:

1. **A GitHub identity** for the Claude Code GitHub Action, which it uses to push commits and post comments.
2. **The cloud-side trust configuration**, so that your cloud accepts the OpenID Connect (OIDC) token GitHub issues to the workflow.
3. **The repository secrets** for your provider, plus two app secrets if you created a custom GitHub App.
4. **The workflow file**, such as `.github/workflows/claude.yml`.

The same four steps apply to Amazon Bedrock, Google Cloud's Agent Platform, and Microsoft Foundry.